**Every listed customer seems to lack EFS status**

A Ruby script loops over a list of user profiles on Claude Platform and finds `nil` where each customer's Enterprise Frontier Safeguards (EFS) status should be, including for approved customers. A Java version would see `Optional.empty()`, Python or Rust code would see `None`, and the raw value is `null`. The list operation is the reason: it doesn't fill in this status. Retrieving each profile with `GET /v1/user_profiles/{id}` returns the real value, in the field called `programs.efs`.